**`max_turns` in the Python Agent SDK**

`max_turns` sets the maximum number of agentic turns in the Claude Agent SDK for Python. It is a field of `ClaudeAgentOptions`, the configuration dataclass passed as `options` to `query()` or `ClaudeSDKClient`. The type is `int | None`, and the default value is `None`.

```python
from claude_agent_sdk import ClaudeAgentOptions

options = ClaudeAgentOptions(max_turns=10)
```